Three emails that the owner was happy with are what Claude is instructed to request when there is no record yet of how a business owner writes. An owner may decline, and then the proposal is to be written in a plain, neutral style and described as un-voiced, with no made-up personality. Where the owner's shared voice profile does exist, the proposal's tone should follow it. This order of steps is laid down in the proposal-builder skill of Anthropic's Small Business plugin.